Giving Claude tools from a C# program happens through the Messages API in the Anthropic C# SDK. What remains open is who drives the tool execution loop. A developer who wants that loop handled automatically can hand it to a helper that ships with the SDK and is still in beta. The helper is found neither in `Anthropic.Models.Messages` nor in `Anthropic.Models.Beta.Messages`. Its namespace is `Anthropic.Helpers.Beta`, and the class is `BetaToolRunner`.

```csharp
using Anthropic;              // AnthropicClient
using Anthropic.Helpers.Beta; // BetaToolRunner (beta)
```